**The `user.message` event and its `content` array**

`user.message` is an event type sent to a Claude Managed Agents (beta) session in a SendEvents request. The event has a `content` array, and text goes into that array as a block with `type` set to `"text"`. Each event names its own `type` and sits inside the `events` array of the request body, which is a JSON object.

```json
{
  "events": [
    {
      "type": "user.message",
      "content": [{ "type": "text", "text": "Hello" }]
    }
  ]
}
```